**The `strictPluginOnlyCustomization` managed setting and Claude Code hooks**

`strictPluginOnlyCustomization` is a managed setting that an organization's administrator can use to lock Claude Code hooks to plugins and managed settings. Hooks are handlers that run automatically at points in a session's lifecycle. With the lock in place, hooks in a user's own settings files don't run. Skills, which can declare hooks in frontmatter, keep those hooks in only three cases: the skill is a plugin skill, it is a bundled skill, or it sits in the managed settings directory. Any other skill still runs, without its frontmatter hooks.